`--program-identifier` selects the program that an `aws bedrock` trusted-access command acts on. An Enterprise Frontier Safeguards (EFS) platform, a company serving Claude to its own customers through Amazon Bedrock, uses three values:

| Value | Program | Account setting |
| --- | --- | --- |
| `anthropic-efs-platform` | EFS platform program (applied to, then enrolled in) | `--opt-in enabled` |
| `anthropic-efs` | EFS | `--opt-in disabled` |
| `anthropic-edc` | Enterprise Data Controls | `--opt-in disabled` |

Disabling the last two could also end the account's zero data retention, so an AWS account that has zero data retention should not be used.